**Q: We run client projects on GoHighLevel boards. What can Task Manager for GoHighLevel actually do with them?**

The plugin's `project-boards` skill works with GoHighLevel Project Management. It shows spaces, lists and columns. It can add project tasks, move them to another column or list, assign them and comment on them, and its description says this happens after approval. One condition applies: the Task Manager for GoHighLevel plugin covers project boards only when Project Management is turned on in your GoHighLevel location.